"All models" is the listed coverage for agent-written workflows in Claude Managed Agents, where a workflow is a program that runs many agents and combines their results. One entry applies to three platforms together: Claude Platform on AWS, Claude Models on Google Cloud (Anthropic managed), and the Claude API. The entry describes the Managed Agents API's support for dynamic workflows, which is in beta.